**Q: Checking my memory on the Pitch Agent's pitch-deck skill: footnotes are the smallest text on the slide, 8-9pt and italic. Correct? And what about tables and bullets?**

Correct. In Anthropic's financial-services repository, the pitch-deck skill gives footnotes, which hold sources and notes, a typical size of 8-9pt in italic, the smallest range in its slide hierarchy. Block content, meaning bullet points and body text, is 11-14pt regular. Table column headers are 10-12pt bold, and the cell content in the table body is 9-11pt regular. All four are described as typical ranges that should be adjusted to the specifications of the PowerPoint template in use.